A colleague pasted a block of JSON into the team chat and told a backend developer, "This is the definition for our MCP server." An MCP server is a program that connects to Claude through the open MCP standard. The developer wanted it in Claude Code and was about to pull the block apart and enter the pieces one at a time.

Claude Code could take the JSON whole. Version 0.2.36, released on April 2, 2025, added a command for adding MCP servers as JSON strings:

```
claude mcp add-json <n> <json>
```

The colleague's text went in the `<json>` position as a string, after the first argument, `<n>`. The command suited anyone whose server definition was already written as JSON. That release also added `claude mcp add-from-claude-desktop`, which imported servers from Claude Desktop.